**How to map a legacy codebase before defining a modernization target**

In Anthropic's September 2026 guide to AI-driven code modernization, the target is the tech stack and behavior that the modernized code must have. Two later steps follow it: the certificate, which is the set of conditions changes must meet to be considered correct in the target state, and the promotion policy, which is the path by which certified changes reach production at the rate they are produced. The guide says understanding the current system is often a good first step toward the target.

1. **Extract what the old code actually does.** Build an inventory of current behavior. According to the guide, this often reveals unknown business logic and edge cases.
2. **Use Claude for discovery.** The guide says Claude can do much of this work by mapping dependencies and documenting workflows that nobody remembers building. The code modernization plugin offers the commands `assess`, `map` and `extract-rules`, which mine business rules with source citations.
3. **Have engineers review the mined rules.**
4. **Fill the gaps.** Claude's discovery alone may not capture how a legacy system fully behaves, the guide cautions. Interviews with business users and developers, and internal documentation, can supply what is missing.
5. **Decide what to change or drop.** The inventory makes this easy, and the answer shows whether the project is a transform (a cross-stack rewrite with fixed behavior) or a reimagine.
6. **For a reimagine, write the spec.** A reimagine is a greenfield rebuild on a new architecture with modified behavior, chosen when behavior must change along with the code. Its target needs everything a transform needs plus a detailed written behavioral spec for the new system, agreed with user groups.